**We run Claude in dev, staging and production. My understanding is that Anthropic's Workspaces were meant for exactly this kind of setup. Is that right?**

Yes. When Anthropic announced Workspaces for the Anthropic API Console on September 10, 2024, it aimed them at developers who use Claude across different environments, and it gave development, staging and production as its examples. It also named developers with different use cases as an audience. For these developers, Anthropic describes Workspaces as providing "an abstraction layer for your overall organization and individual API keys." Each Workspace is a unique environment, so a team with your setup could have one that aligns with each of its three environments.